Before sharing a chat in Claude, or a single result from that chat, a user should look over any animation, interactive chart, network, 3D view, or map that is about to go out. The reason is how Claude Science builds these results: the data on display is included in the file, so it goes along when the file is shared.